**Staying at a 200K window in Claude Code on Amazon Bedrock**

Several models start with a 1M token context window in Claude Code on Amazon Bedrock even though their IDs carry no `[1m]` suffix. Fable models, Sonnet 5 and later, and Opus 4.7 and later do so on both the Invoke API and the Mantle endpoint, and Haiku 5.5 does so on the Invoke API. If you prefer 200K over that default, opt out by setting `CLAUDE_CODE_DISABLE_1M_CONTEXT=1`.